MCP Tunnels, Anthropic's private beta feature for connecting Claude to MCP servers in a private network, has four prerequisites. The first is a deployment target: a Kubernetes cluster for Helm, or a VM with Docker and Docker Compose. The second is an Anthropic API token for the Tunnels API. The third is outbound network access. The fourth is one or more MCP servers in the private network that the MCP Gateway, the Anthropic-provided routing component, can reach.